`zdx-audit-software-inventory` is a skill in the Zscaler plugin for Claude that audits the software inventory across an organization's devices using data from ZDX, Zscaler's digital experience product. It lists installed software, filters by location, department or user, and drills into specific software version details. The plugin's `/audit-software` command also audits software inventory with ZDX data, for compliance and vulnerability assessment.